**A Compliance API remote session call returned 429 with `retry-after: 1`. I waited a second, retried, and got another 429. The headers even show requests remaining. What's going on?**

That pattern fits the second request budget that the remote session endpoints (for sessions running in the cloud) carry on top of the shared Compliance API limit. A 429 from this budget always sends `retry-after` as `1`. The value is a minimum wait and doesn't tell you when the budget really resets.

The headers won't help either: any `anthropic-ratelimit-*` values on that response describe the shared limit, which explains the remaining requests you see. Wait at least the one second, and if the 429 comes back, back off exponentially instead of retrying every second.